Claude Mythos 5.2 has classifier refusals listed in the Messages API on Amazon Bedrock (bedrock-runtime), Claude Models on Google Cloud and Microsoft Foundry (hosted on Anthropic), each with the status Available. The term refers to a response that carries `stop_reason` of `refusal` because a safety check declined the request. Amazon Bedrock, Claude Platform on AWS and Microsoft Foundry (hosted on Azure) do not include Claude Mythos 5.2 in their lists, so within AWS the bedrock-runtime platform is the only one that does.